**A connector works on claude.ai but is missing in Slack**

When a connector you rely on at claude.ai seems absent in Slack, look at where the conversation is happening. In a one-to-one DM, Claude is running on your claude.ai account, so that account's connectors apply. In a channel, Claude has what an admin attached, and your personal connectors come into play only for your own tasks once you've given permission. For a service missing from a channel, you can ask your admin to add a Claude Tag connection.